**Any way to pay for Claude Ultra without a card?**

That depends on where you subscribe. Claude Pro, Max, and Ultra subscriptions purchased on the web accept only credit or debit cards, with no alternate payment methods. If you subscribe through Claude for iOS or Claude for Android, the Apple App Store or Google Play handles the payment and determines which payment options are available. In that case you also manage your payment method and receipts through your app store account.